A Claude Security finding can be resolved because it was fixed, was a duplicate, was a false positive, was accepted as a risk, or for another reason. The Compliance API feed (`GET /v1/compliance/activities`) encodes these five categories as `"fixed"`, `"duplicate"`, `"false_positive"`, `"accepted_risk"` and `"other"`. The category sits on a `claude_security_finding_updated` activity in the field `resolution_reason`. An activity whose `action` is `"reopened"` or `"unspecified"` has no reason set, since only `"resolved"` carries one.